**Is the HIPAA status of workload authorization grants specific to that feature, or does it come from Managed Agents? And which endpoints do the data-handling terms cover?**

It is shared across the product. Workload authorization grants, the beta feature that lets a Claude Managed Agents agent call an OAuth-protected MCP server as itself, are not eligible for HIPAA, and that status applies to all Managed Agents sub-features. Choosing a different Managed Agents sub-feature for authentication therefore leaves the status unchanged.

The data-handling terms for workload authorization grants apply to three endpoints:

- `/v1/agents`
- `/v1/sessions`
- `/v1/environments`